**Read-only entries in a Claude Tag Bundle: causes**

A read-only entry is a domain entry (an allow or block entry in a Bundle) that carries a setting the Claude Tag API can't set. Examples of such settings are:

* A condition, which is visible in `match.condition`
* A priority of its own, which moves the entry's place in the order of precedence that Agent Proxy uses to check requests
* An approval requirement

These entries have `read_only` set to `true`, and updating or deleting one returns `400` with `domain_read_only`. The API is in beta and is offered only to Claude Enterprise organizations.